Anthropic's privacy policy, at https://www.anthropic.com/legal/privacy, can be given to Claude so that a user learns how shared work is stored and used. The user starts a new chat at claude.ai and sends a prompt like this one from the Claude Academy course AI Fluency for Scientists (beta):

```
Read this privacy policy: https://www.anthropic.com/legal/privacy

Answer the questions below from this document only.
1. How is my data used, and stored?
2. Is my data used to train models, and what choices do I have?
```

On Team and Enterprise plans, the user should give Claude the agreement covering their plan in place of this link.